"Here're the files and directories up to 2 levels deep in /memories, excluding hidden items and node_modules:" is the opening line of a listing that an application sends back to a Claude 4 or later model. Rows follow, each holding a size, a tab (written `\t`) and a path, for instance `2.0K\t/memories/refund_policies.xml` or `1.5K\t/memories/customer_service_guidelines.xml`. In Anthropic's example, that text is the `content` of the `tool_result` block answering a `view` of the `/memories` directory, a command of the Claude API memory tool.